**Q: What's the right order of steps for EFS on Claude Platform when internal tools and the customer product sit in different organizations?**

For Enterprise Frontier Safeguards (EFS, in beta) on Claude Platform, follow this sequence:

1. Apply in the Verification Portal, Anthropic's site for applying to programs, from the organization that serves customers.
2. Wait for approval, and keep the portal closed in the internal organization during that time.
3. After approval, link the internal organization.

The second step matters because opening the portal from the internal organization before approval can block the link you need later. Tell the internal organization's admins about this before you submit.